**Q: I'm new to speaking with Claude out loud. Should I talk slowly and leave clear gaps, like with an automated phone menu? And do I have to wait until it finishes an answer?**

No on both counts. Claude's voice mode, where you speak and Claude replies aloud, is designed to follow natural speech patterns, so slowing down or adding artificial pauses is unnecessary. Talk the way you normally would.

Waiting isn't required either. When Claude heads in the wrong direction, begin speaking, and it will stop and listen to you.

One habit does help: if your question has several parts, ask them one at a time instead of packing them all into a single long request.